**Q: We host static sites on Cloudflare. How would the CopilotKit finance assistant from claude-quickstarts be split between frontend and backend there?**

Put the frontend on Cloudflare Pages and the server on a Node platform, because Cloudflare Workers does not run the quickstart's Express server.

A split deployment takes two steps. First, build the frontend with `VITE_COPILOT_RUNTIME_URL` pointing at your server's `/api/copilotkit`, and deploy `web/dist` as a static site. That build variable defaults to `/api/copilotkit`, and Vercel or Netlify work for the static site as well as Cloudflare Pages. Second, run the server on any Node host with `ALLOWED_ORIGINS`, the comma-separated list of CORS origins, set to the frontend's origin.